**Signing in and out of an Anthropic account in Claude Code**

Account sign-in is controlled from within a Claude Code session by a pair of commands. When you want to end the signed-in state for your Anthropic account, send `/logout`. When you need to sign in to an Anthropic account, whether for the first time or after signing out, send `/login`.